`claude_file_deleted` is the Claude Compliance API activity that records the deletion of a file. Its required `claude_file_id` field holds the tagged ID of the deleted file, for example "claude_file_01HX...". The activity also defines a `filename` field, but that field is deprecated and is no longer populated. The name can't be looked up once the file is deleted, so the ID is what identifies the file in this record.